A toy company gave its puzzle team and its plush team one workspace each, inside a single Google Cloud project, expecting each team's instruction packs for Claude to stay its own. Then a puzzle developer noticed she could manage the plush team's packs.

The packs are custom Agent Skills on Claude Models on Google Cloud (Anthropic managed), and this is how access works there. Each Skill belongs to one workspace. An IAM role, however, applies to every workspace in the Google Cloud project. Workspaces therefore don't separate who can read, use or manage Skills, and a role granted for puzzle work reaches the plush workspace too.

For separate access, the company should use separate projects: one Google Cloud project for the puzzle team and another for the plush team. Adding more workspaces to the shared project would leave the overlap in place.